An engineering manager is uneasy that the assistant which rewrote a module might also eyeball the old and new outputs and declare them close enough. He wants to know who makes that call.

In the code-modernization plugin's `modernize-transform` command, a script makes it. When the legacy code can run locally, Claude saves both systems' outputs, lists the pairs in `cases.json`, and runs:

```
python3 "${CLAUDE_PLUGIN_ROOT}/scripts/compare.py" analysis/$system/equivalence/cases.json --out analysis/$system/EQUIVALENCE.json
```

`$system` is the name of the system being modernized, and the result is written to `EQUIVALENCE.json`. The command's instruction to Claude is explicit: "That script, not your judgment, decides same or different." A difference that is to be accepted anyway goes into the case's `approvedDifference` with a reason, and only a person accepts it.